For individual account holders who want to look back on how they use Claude each month, a beta feature arrived in the Claude changelog entry dated July 9, 2026. That entry, filed under the Claude product, also said that people can now set break reminders and quiet hours. The monthly recap it announced goes by the name Reflect.